**Three mistaken assumptions about Claude's effort parameter, corrected**

Effort, set through `output_config.effort` in the Claude Messages API, determines how many tokens Claude spends on a response. The assumptions below sound plausible and lead to bugs or wasted spend.

**"On Claude Opus 4.5, setting effort replaces the thinking budget."** The two work alongside each other on that model, whose only thinking mode is extended thinking. The effort level is chosen for the task first. The thinking token budget, `budget_tokens`, is then set with the needed reasoning depth in mind. Note that Claude Opus 4.5 is deprecated on Anthropic-operated platforms.

**"At `max` effort, each step of my agent will contain a thinking block."** Take Claude Sonnet 5.5 with adaptive thinking, the mode where Claude determines when and how much to think. A higher level makes thinking more likely and longer, but it offers no guarantee per request. Inside a tool-use loop, a follow-up request that merely processes tool results can come back without thinking, whatever the level.

**"Changing the top-level effort between requests is free."** The change does work: because the top-level value applies to a whole request, sending a new one runs that later stretch of the conversation at the new level. The price is paid in prompt caching, the reuse of prompt prefixes from earlier turns. The rendered prompt is shaped by top-level effort, so cached prefixes can be invalidated in part or in full when the value moves.